A cleanup script working through projects in the new projects experience might wait the one second a Compliance API 429 asks for, retry, and be refused again. One second is only the minimum wait here, and repeated refusals call for exponential backoff. Calls to `DELETE /v1/compliance/apps/projects/{project_id}` on such projects, and to `DELETE /v1/compliance/apps/chats/files/{claude_file_id}` on their files, count against more than the shared limit. They also consume the parent organization's delete budget, whose 429 responses set `retry-after` to `1`.